Seeing the actual claims in a workload's token is the first check in a SPIFFE federation setup for the Claude API, done before the SDK is integrated. Whatever the SPIFFE implementation, the method is to fetch a JWT-SVID (the signed workload token), decode its payload, and confirm the claims fit the Anthropic federation rule. Non-SPIRE products do the fetch through their CLI or Workload API client. With SPIRE, the token comes directly from the agent through `spire-agent api fetch jwt`:

```bash
spire-agent api fetch jwt -audience https://api.anthropic.com -socketPath /run/spire/sockets/agent.sock -output json \
 | jq -r '.[0].svids[0].svid' \
 | jq -rR 'split(".")[1] | gsub("-";"+") | gsub("_";"/") | @base64d | fromjson'
```